When a case summary is already addressed to the supervising professor, flagging it for supervision adds nothing, so an internal status in Anthropic's legal-clinic plugin carries no flag. A letter updating the client is another matter: it is client communication, and for that reason it usually triggers a flag. The word is "usually", and the routing follows the clinic's CLAUDE.md config file. Both rules come from the `status` skill in the claude-for-legal GitHub repository.